An infrastructure engineer, Sofia, has been splitting a three-hour firmware test into chunks because Claude Code keeps stopping it in her unattended pipeline. Environment variables, all in milliseconds, let her raise the limit on background Bash and PowerShell commands instead.

- **30-minute default**: set `BASH_DEFAULT_BACKGROUND_TIMEOUT_MS` above `1800000`. It needs Claude Code v2.1.336 or later and leaves foreground timeouts alone. Going past 2 hours also requires a higher maximum.
- **10-minute default** in a `-p` run whose prompt is passed as text: set `BASH_DEFAULT_TIMEOUT_MS` above `600000`.
- **2-hour maximum**: set `BASH_MAX_TIMEOUT_MS` above `7200000`.

If the 30-minute default is the one that applies to her, four hours of room looks like this:

```bash
export BASH_DEFAULT_BACKGROUND_TIMEOUT_MS=14400000
export BASH_MAX_TIMEOUT_MS=14400000
```

Raising `BASH_DEFAULT_TIMEOUT_MS` or `BASH_MAX_TIMEOUT_MS` changes foreground timeouts as well.